**Q: I'm new to self-hosted sandboxes in Managed Agents. When my loop finishes with an item from the SDK's work poller, do I have to tell Anthropic I'm done with it?**

By default, the poller does that for you. The work poller (`work.poller()` in Python, `new WorkPoller()` in TypeScript, `environments.NewWorkPoller()` in Go) has an `auto_stop` option, named `autoStop` in TypeScript and `AutoStop` in Go. It controls whether the poller posts a stop signal for each work item once your loop body finishes with it, and it defaults to `true` (`True` in Python).

To turn it off, pass `False` in Python, `false` in TypeScript, or `param.NewOpt(false)` in Go. Do so if your loop calls `EnvironmentWorker`'s `handle_item()` or launches a sandbox and moves on. Managed Agents is in beta.